**Getting Claude to use a data toolset the right way**

A business reporter is tracing who leads a few private startups and how much money they have raised. He has seen search tools give poor answers when queried carelessly, and he asks whether Claude gets any guidance on querying this data.

With the PrivCo Data plugin from the Claude marketplace, it does. The plugin includes a skill called privco-mcp-search, which is a set of instructions for Claude. The skill tells Claude how to use the PrivCo MCP tools correctly for company, people and funding queries, the three kinds his story involves.

The tools it applies to are named with this pattern:

```
mcp__privco-data-mcp__*
```

The asterisk stands for the rest of each tool's name. The reporter doesn't have to find the skill separately, since it is included in the plugin alongside the Privco Data MCP server.